**Q: Surely the workflow picks a model for each inline agent it spins up? I assumed Claude Managed Agents would mix models inside a run automatically.**

It doesn't. An inline agent, meaning one that the workflow defines itself, uses the model of the agent that the session runs. If the session's agent is on `claude-opus-5-6`, the inline agents in its runs are on `claude-opus-5-6` too.

To bring in another model, create those agents ahead of time and list them in the `predefined_agents` list of `workflows`. In Python, with the Managed Agents beta:

```python
reader = client.beta.agents.create(name="reader", model="claude-haiku-5-5")

lead_agent = client.beta.agents.create(
    name="lead",
    model="claude-opus-5-6",
    multiagent={
        "type": "multiagent_20261001",
        "workflows": {
            "type": "enabled",
            "predefined_agents": [{"type": "agent", "id": reader.id}],
        },
    },
)
```

Runs started by `lead` can then use `reader` on `claude-haiku-5-5`. The `multiagent_20261001` type isn't available on Amazon Bedrock.